Two teams at a veterinary clinic network picked the same label for their scheduling helpers, and the second team's upload through the Claude Enterprise Plugins API bounced. Their developer's shortcut was to push the files as a new version of whatever already held the name.

That shortcut can add a version to someone else's plugin. A `409` with `error_code` set to `plugin_name_taken` says the marketplace already holds the name, and `details.plugin_id` points to the holder:

```json
"details": {
  "error_code": "plugin_name_taken",
  "plugin_id": "plugin_01Hq3vX8kZcN2mB7pR4tY9wL"
}
```

Fetch it with `GET /v1/organizations/plugins/{plugin_id}` and check `created_by`, which is `null` if no creator was recorded. Send versions to that plugin only when it is the one you intended to update. In every other case, including a response with no `plugin_id`, choose a different name and upload again.